**I'm writing retry logic around Glean API calls. What should happen on a timeout versus a rate limit?**

Handle them differently. The enterprise-search skill's Glean API reference, in Anthropic's claude-tag-plugins repository, says a `408` status means the search timed out. The advice there is to retry with a narrower query or with a datasource filter, which restricts the search to particular source apps such as `slack` or `confluence`. A `429` status means the caller is rate limited, and the instruction is to back off and retry once. In short, the `408` retry changes the request, while the `429` retry waits first and is limited to a single further attempt.